How many issues of each severity did Claude Code Review report per day? The analytics dashboard at claude.ai/analytics/code-review answers this with daily totals split by severity level, based on the reviews Claude posted within the time range you select. Look for them under the heading "Code Review findings", one of the dashboard's five sections.